**Do I have to retype everything after fixing my key?**

*My first attempt to add our Google Cloud KMS key on claude.ai failed because the organization label was wrong. That's corrected now. Is it a full do-over of the form?*

No retyping is needed. After a failed attempt to add a customer-managed encryption key (CMEK) on claude.ai, the dialog box reopens with the details you entered earlier. The retry takes four actions:

1. Click **Add key** again.
2. Select the checkbox.
3. Click **Continue**.
4. Click **Add**.

Clicking **Add** runs the check on your key again. If "The encryption key couldn’t be added." comes back, the check failed once more, so review the other Google Cloud KMS causes: domain restricted sharing, or a disabled or destroyed key version.